Claude Managed Agents (beta) lists seven 5-series models across the Opus, Sonnet and Haiku families. Opus has three entries, `claude-opus-5-6`, `claude-opus-5-5` and `claude-opus-5`. Sonnet mirrors them with `claude-sonnet-5-6`, `claude-sonnet-5-5` and `claude-sonnet-5`. Haiku has a single 5-series entry, `claude-haiku-5-5`. An agent's definition includes its model, and each of these IDs is supported for that role.